Devon manages a touring folk band and wants help writing show announcements and sending them out across the band's accounts. His worry is a wrong date going public, so he wants a tool that checks with him along the way.

In the JuzPost - Social Media Scheduler plugin for Claude, this work belongs to the skill called `social-media-scheduler`. It drafts, schedules and publishes social media posts with JuzPost, and its description includes confirming with the user. That confirmation step is Devon's chance to look over the details. The skill's reach covers YouTube, Instagram, Facebook, TikTok, X, LinkedIn, Pinterest, Bluesky, Threads, Tumblr and WordPress, so the band's YouTube, TikTok and Bluesky accounts are all on platforms it supports. It is one of two skills in the plugin, the other being `setup`.